Priya, a backend developer at a small startup, has been asked to pull live audio out of her team's Zoom calls, and she is looking at a folder of guides with no idea which to open first. The zoom-rtms skill answers that with a fixed reading order. It is the reference skill for Zoom Realtime Media Streams (RTMS) in the partner-built Zoom plugin of the anthropics/knowledge-work-plugins GitHub repository, and it gives newcomers six steps:

1. Run preflight checks first (`RUNBOOK.md`).
2. Understand the architecture (`concepts/connection-architecture.md`).
3. Choose an approach, SDK or manual.
4. Understand the lifecycle (`concepts/lifecycle-flow.md`).
5. Configure media types (`references/media-types.md`).
6. Troubleshoot issues (`troubleshooting/common-issues.md`).

Priya therefore opens `RUNBOOK.md` before anything else. She reads about the architecture before picking between the SDK and the manual route, and she leaves troubleshooting for last.